In programmatic tool calling, the calls to your tools are made from code that runs in the code execution container on Claude Platform. Claude invokes the tools through that code. The alternative that this replaces is one model round trip for each call, in which every tool call needs its own exchange with the model.